**`predefined_agents` and `type` in a merged multiagent update**

`predefined_agents` is the list of agents found inside the `subagents` and `workflows` settings of an agent's `multiagent` block in Claude Managed Agents (beta). When the stored block and the update both use `multiagent_20261001`, the update is merged, but a `predefined_agents` list in the request replaces the stored list. A new `type` on a setting has a similar effect: sending a value such as `{"type": "disabled"}` replaces the stored setting, and the fields that the new value omits take their defaults.